Before Claude Cowork can report on cloud cost anomalies, it needs a baseline to compare against and a map of who owns what. Last month's report, the billing CSV and your tag-to-team mapping supply both. Drop all three into a single location and grant Claude access through the Claude desktop app. That location is the working folder, and the finished anomaly report is saved there too.